Client-side tools provided by Anthropic on the Claude API split responsibility in two. Anthropic defines the tool, meaning its name, its schema and the pattern in which Claude uses it. The developer's harness, which is the application code that receives Claude's tool calls and handles them, performs the actual execution. Anthropic also supplies reference implementations for client-side tools. Bash, the text editor and memory are examples of this category.